**The PDF of my book has a cover and front matter, so the number printed at the bottom of a page doesn't match what my PDF reader displays. Which number should I give Claude?**

Give Claude the number your PDF viewer shows. When you refer Claude to specific pages of an uploaded PDF, use the PDF page numbers from the viewer, not the page numbers printed on the document itself. For example, if a chapter starts on a page printed as 1 but your viewer lists it as page 9, ask Claude about page 9.